**One person, two JSON shapes**

A helper that extracts a person's ID and email address from Claude Compliance API records needs two branches. On records from the beta user preferences endpoint (Claude Enterprise organizations only), it must step into a nested object and read `user.id` and `user.email_address`. On List Compliance Group Members records the values are flat, named `user_id` and `email`. When the output should also show a group member's full name, the organization users list supplies it as `full_name`.